# Worked Example: A Checkout Latency Alert with Claude Tag

A team has Claude Tag in its on-call channel, with monitoring, paging and the code host connected, and the admin's permissions allow Claude to run rollbacks there. One Tuesday morning the alert integration posts two alerts, each tagging @Claude. Sana is on call.

**Diagnosis.** With Respond automatically on, Claude starts before anyone on the team tags it. It does what Sana would otherwise have done first: it works out whether the alerts are real and what changed. Its reply lands in the checkout alert's thread and covers both alerts, stating what broke, why and a proposed fix. Claude mentions Sana because the channel's standing instruction says to mention whoever is on call.

**Discussion.** The thread is open to the whole team. A teammate who sees a mistake in the diagnosis, or who can answer a question from Claude, replies there, and that reply steers Claude.

**Verification.** Claude has proposed rolling back a deploy, and Sana checks the claim before agreeing. She opens the linked pull request and the latency dashboard and confirms the order of events: the deploy has to come before the latency rise.

**Rollback.** Until Sana approves, Claude leaves the rollback unrun. She gives her approval in the alert's thread. Claude then carries out the rollback step from the team's runbook through the channel's deploy connection and confirms the recovery.

**Fix.** Later, Claude posts the fix for the incident as a draft pull request, together with an incident summary page.